Between two careers, a small business and a decade of job changes, Owen has accumulated many accounts and a tangled tax situation. He assumes any AI would run out of room partway through and plans to split his retirement analysis into small separate chats.

Splitting it up is not needed. For complex plans with many accounts, tax considerations and interdependent variables, Claude handles longer-running analysis without hitting context limits. It does this by spinning up sub-agents that model different scenarios in parallel, and it then synthesizes their results. Owen can give Claude Opus 5.5 his full set of financial documents and one description of what he wants to learn, and let the analysis run. What comes back reflects the documents he provided, so he should review any strategies with a qualified financial professional before acting on them.